Teams that want web search in Messages API calls as well as in Managed Agents can choose among three platforms: Claude Platform on AWS, Claude Models on Google Cloud (Anthropic managed), and the Claude API. On each of these, both APIs list the web search tool as available for all models.